Contextual embeddings, the technique of adding context to each chunk before embedding it, cost money only at ingestion and carry no per-query costs. The Claude Cookbook guide "Enhancing RAG with contextual retrieval" (September 13, 2024) gives the one-time figure as about $3 for its dataset of 9 codebases. That estimate applies to this particular dataset and assumes that prompt caching is used.